A real estate analytics firm started an agent run with a $25.00 ceiling. The client then widened the scope, and the developer needs $40.00 of room without starting over.

Claude Managed Agents (beta `managed-agents-2026-04-01`) lets him edit an existing session budget, the hard spend cap set when the session was created. He posts a new `budget` object to the session's own URL, with the amount in cents as an integer string. The new cap may be higher or lower than the previous one. Either way it must exceed the list cost that the session has already consumed, so after $18.00 of consumption a $15.00 cap does not qualify. In cURL:

```bash
curl -X POST https://api.anthropic.com/v1/sessions/$SESSION_ID \
  -H "Content-Type: application/json" \
  -H "x-api-key: $ANTHROPIC_API_KEY" \
  -H "anthropic-version: 2026-10-21" \
  -H "anthropic-beta: managed-agents-2026-04-01" \
  -d '{ "budget": { "type": "limit", "max_list_cost": { "amount": "4000", "currency": "USD" } } }'
```